**`error.details.error_code` values for Create Skill Version**

`error.details.error_code` is the response-body field in which the Claude API's Create Skill Version endpoint (`POST /v1/skills/{skill_id}/versions`) reports its specific error codes. Five come with HTTP status 400: `claude_code_key_creator_not_member`, `cmek_key_disabled`, `cmek_key_network_blocked`, `organization_on_hold` and `storage_quota_exceeded`. One comes with HTTP status 503: `cmek_context_unavailable`. The endpoint can also return the general HTTP errors that any method can return.